**Should my app resume automatically the instant a customer reports buying credits?**

It can try, but it should expect another refusal. With Claude Platform OAuth linked billing (beta), where requests are charged to the customer's Claude organization, a credit purchase can take some time to apply. A request sent soon afterward can still return 402 `linked_organization_spend_limit_reached`. If the organization had no billing set up before the purchase, 403 `user_profile_not_billable` can linger as well. In either case, try again later.

A positive balance isn't a guarantee either. Some credits can't pay for linked billing requests, so a customer whose balance is above $0 USD can still get the `402`. If it persists, their spend cap for your app and their monthly spend limit also need checking.